**Connecting a TypeScript MCP client with machine credentials**

After a TypeScript service has built a client credentials provider, whether from a client secret or a JWT private key, the connection steps are the same: create the client, create the transport, connect, call the MCP (Model Context Protocol) server, and close the transport. The provider is attached to the transport rather than to the `Client` constructor, using the `authProvider` option of `StreamableHTTPClientTransport`.

```typescript
import {
  Client,
  PrivateKeyJwtProvider,
  StreamableHTTPClientTransport,
} from "@modelcontextprotocol/client";

const provider = new PrivateKeyJwtProvider({
  clientId: "my-service",
  privateKey: process.env.CLIENT_PRIVATE_KEY_PEM,
  algorithm: "RS256",
  expectedIssuer: "https://auth.example.com",
});

const client = new Client(
  { name: "my-service", version: "1.0.0" },
  { capabilities: {} },
);
const transport = new StreamableHTTPClientTransport(
  new URL("https://mcp.example.com/mcp"),
  { authProvider: provider },
);

await client.connect(transport);
const tools = await client.listTools();
console.log("Available tools:", tools.tools.map((t) => t.name));
await transport.close();
```